An IT lead supporting a company's legal department asks a practical question before rollout: if the lawyers stop using this tool someday, will their case records be stuck in a format only the tool can open?

For the Litigation Counsel Plugin (`litigation-legal`) in Anthropic's claude-for-legal repository, the portfolio log and the per-matter files are checked into the folder as plain text, with nothing proprietary. The two formats were chosen for different readers. The log, `matters/_log.yaml`, is YAML because rollup skills can parse it. One such skill is `portfolio-status`, which summarizes risk, deadlines and staleness across the log. Per-matter files such as `matter.md` and `history.md` are markdown, because that is where counsel reads and edits.

The plugin treats `_log.yaml` as the source of truth for portfolio state, and its README tells users to keep it clean.